**`image` and `document` blocks inside a Claude API `tool_result`**

When the `content` of a `tool_result` block is a list, it can combine a `text` block with an `image` or a `document` block, so a client tool can give Claude more than words. An image can use a `base64` source with a `media_type` such as `image/jpeg`:

```json
[
  { "type": "text", "text": "15 degrees" },
  {
    "type": "image",
    "source": { "type": "base64", "media_type": "image/jpeg", "data": "/9j/4AAQSkZJRg..." }
  }
]
```

A document can use a plain-text source:

```json
{
  "type": "document",
  "source": { "type": "text", "media_type": "text/plain", "data": "15 degrees" }
}
```